**An agent that hangs with repeated failed tool calls**

If a Python agent built on the Claude Agent SDK appears stuck and the console shows the same tool call failing again and again, the agent may be looping on a name that does not match any actual tool. A misspelling can cause this, and so can an incorrect server prefix. In anthropics/agent-sdk-workshop, the place to look for the mistake is `allowed_tools`, where each entry should be compared with the tool's real name.